# The docx skill's redlining workflow, in order

Redlining is document review with tracked changes. The docx skill, reproduced in Anthropic's article "How to create Skills: Key steps, limitations, and examples" of November 19, 2025, gives Claude a workflow in which the changes are planned in markdown and then implemented in OOXML, the XML of the Word file. One warning is marked critical: the tracked changes are complete only if ALL changes are implemented systematically. Six steps follow one another.

1. **Get a markdown representation.** Pandoc converts the file and keeps its tracked changes:

   ```bash
   pandoc --track-changes=all path-to-file.docx -o current.md
   ```

2. **Identify and group changes.** Claude lists everything that must change and sorts it into batches of 3-10 related changes.

3. **Read the documentation and unpack.** After reading `ooxml.md`, Claude runs:

   ```bash
   python ooxml/scripts/unpack.py <file.docx> <dir>
   ```

4. **Implement changes in batches.** Each batch goes into a single script and is tested before the next begins. The skill's reasons are that a smaller batch makes errors easier to isolate, permits incremental progress and stays efficient.

5. **Pack the document.** Once every batch is complete, the directory becomes a .docx again:

   ```bash
   python ooxml/scripts/pack.py unpacked reviewed-document.docx
   ```

6. **Final verification.** The packed file is converted to markdown and searched:

   ```bash
   pandoc --track-changes=all reviewed-document.docx -o verification.md
   grep "original phrase" verification.md  # Should NOT find it
   grep "replacement phrase" verification.md  # Should find it
   ```

   Claude also checks that no unintended changes were introduced.

Pandoc therefore appears at both ends of the sequence with the same `--track-changes=all` option, producing `current.md` for planning and `verification.md` for checking.